# Design note: how Claude for M365 limits text in usage events

Usage events are the named records that Claude for M365, the Claude add-ins for Office apps, sends about its own operation. They pass through two stages: the add-in sends them to Anthropic's server at `pivot.claude.ai`, and that server forwards them to Anthropic's event logging service. An event holds properties such as counts, durations, the model, and the Office app with its platform and version. It also holds the device identifier and an ID for the task pane session, plus account and organization IDs under a Claude account sign-in.

**Filtering in the add-in.** Before an event leaves, the add-in drops the fields known to carry file names, file paths, error text, and the names of connectors and their tools. The filter works on field names, so such text is not removed from a field the filter does not name.

**Reduction at the server.** Some free text reaches the server but goes no further. With a Claude account sign-in, a user can rate a response and comment on it, and the server forwards how long the comment is, not what it says. If a user types a job role missing from the list, the server forwards only the choice of Other.

**Hashed values.** Two hashes appear on events, and neither is salted. Events for loading an Excel workbook or a PowerPoint presentation include a hash of the file's path or address. When the user is signed in to Office, events include the hash that chat history is keyed to, and anyone who knows the user's Entra ID object ID can match it. An Office sign-in also adds the Entra ID tenant ID and the domain of the user's email address.